**The `anthropic_beta` body field in InvokeModel requests**

`anthropic_beta` is the request body field from which Amazon Bedrock reads beta values in the InvokeModel format. Bedrock does not read them from the `anthropic-beta` header. A Claude Desktop LLM gateway that forwards in this format therefore has extra work for the provider's Auto mode review, which checks Claude's actions. Whenever a request's `anthropic-beta` header carries `dangerous-tool-use-2026-09-03` or `dangerous-tool-use-2026-10-15`, the gateway needs to put that same value in the `anthropic_beta` field. A request carries one value or the other, so the gateway should handle both.